**Our scripts use the Admin API for EFS setup on Claude Platform. Can nobody on the team ever touch the Console?**

Someone has to visit it, because the setup file comes from the Claude Console even when you take the API route. On Claude Platform, the Admin API handles three operations for a customer-owned bucket under Enterprise Frontier Safeguards (EFS, in beta): registering it, activating it, and attaching it.

The alternative is to create the bucket, its key, and its roles in your cloud account and then connect them in the Claude Console. With the Admin API your scripts take over the register, activate, and attach steps, while getting the setup file remains a Console step.